**`external_storage_id` path parameter (Get External Storage, Claude API beta)**

`external_storage_id` is the string path parameter of `GET /v1/organizations/external_storage/{external_storage_id}`. It selects which External Storage to retrieve, an External Storage being a bucket in the organization's own cloud account that receives inference data. The ID starts with `estrg_`, for example `estrg_01SDCCSbTxrXDpWc1phhtcfK`. One exception applies: through Claude Platform on AWS, storage whose `provider_config.type` is `aws` is identified by its bucket ARN instead of an `estrg_` value.